A freelance developer who builds online shops for boutique brands wants to know how a ready-made shopping agent could be wired to a client's actual store. One commerce company quoted in Anthropic's article "Building commerce agents with Claude" described such a link. It said it is building on Anthropic's blueprints, the reference shopping and merchant agents for Claude, "with a reference storefront implementation that connects them to a merchant's store through Catalog, UCP and Shop Sign-in." The company's stated reason is that it wants its merchants to be everywhere customers are shopping, which increasingly means a conversation with an agent. According to the company, merchants can use Claude to build agents that help customers find products, check out, and answer questions about their orders.